`url` on a `github_repository` resource accepts exactly one shape in Claude Managed Agents (beta): `https://github.com/<owner>/<repo>`. It must be the HTTPS address, and it must not end in `.git`. Anything else, SSH URLs included, is rejected with an `invalid_request_error`. In C# the field is `Url`, and in Go it is `URL`.

```python
# Accepted
{"type": "github_repository", "url": "https://github.com/org/backend"}

# Rejected: .git suffix
{"type": "github_repository", "url": "https://github.com/org/backend.git"}
```